**Choosing the server-side or local auto mode classifier on a direct API connection**

Claude Code users connected directly to the Anthropic API can pick where the auto mode classifier runs. Opting out of the server-side classifier has a cost, since the local classifier that takes over counts toward usage. The switch is `0` to opt out and `1` to opt in, set on `CLAUDE_CODE_AUTO_MODE_SERVER`. That variable began applying to direct Anthropic API connections in Claude Code 2.1.281, on September 23, 2026.

```bash
CLAUDE_CODE_AUTO_MODE_SERVER=1
```